**`--load-duration` and `elapsedMs` in MCP Inspector load tests**

`--load-duration <sec>` stops an MCP Inspector load test from starting new calls once the time is up, but calls already in flight finish. As a result, the summary's `elapsedMs` can exceed the window by up to one call. Each call remains bounded by the server's request timeout, `requestTimeout` in the catalog or config file. A run that reaches its duration is measured over at least the full window, so the five-second run below reports 1 call per second.

```bash
mcp-inspector --cli <server> --method tools/call --tool-name search \
  --tool-arg query=mcp --load --load-rate 1 --load-duration 5
```